Plans, routines, routine folders and custom exercises are the four things named in the create tools of a gym workout plugin for Claude: `create_hevy_plan`, `create_hevy_routine`, `create_hevy_routine_folder` and `create_custom_exercise`. Routines also have an update tool, `update_hevy_routine`. The plugin offering these five tools is Hevy, listed in the Claude marketplace for the mobile workout tracking app of the same name.